`sensitivity_labels.type` reports the result of Anthropic's Microsoft Purview label read in a file frame, the message that the beta file checks of Claude Enterprise Inference hooks send to an AI security server. Its answers are:

- `found`: `labels` lists what was found.
- `unreadable`: the file can hold a label, but none could be read.
- `not_applicable`: Anthropic doesn't read labels from this kind of file.
- `not_checked`: the read was skipped or didn't finish.

The verdict for each answer is the organization's policy, which must cover `unreadable` and `not_checked`. Handle an unknown value as `not_checked`.